**Is OTEL_METRICS_EXPORTER limited to one value in Claude Code? I'd like console output for debugging while still sending to OTLP.**

It accepts more than one. Give `OTEL_METRICS_EXPORTER` a comma-separated list, and Claude Code sends its metrics to each exporter you name. This configuration uses the console and OTLP (the OpenTelemetry protocol) together, with `http/json` as the OTLP transport:

```bash
export CLAUDE_CODE_ENABLE_TELEMETRY=1
export OTEL_METRICS_EXPORTER=console,otlp
export OTEL_EXPORTER_OTLP_PROTOCOL=http/json
```

Set all three before you run `claude`. After the session starts, check your backend for `claude_code.session.count` to confirm that the OTLP side is working.